Snyk MCP, as described in the Claude marketplace listing for the Snyk Security plugin, enables AI assistants to run security scanning on four kinds of target: code, dependencies, infrastructure and containers. The listing says it integrates Snyk's security capabilities directly into an AI-assisted development workflow. The stated aim is to proactively identify and fix vulnerabilities during code generation and review.